**`UserMessage` (Claude Agent SDK)**

`UserMessage` is a core message type in the Claude Agent SDK for Python and TypeScript, and it appears in two situations. First, the SDK emits it after each tool execution, holding the tool result content that is sent back to Claude. Second, it is emitted for any user input that the application streams in while the agent loop is still running. A `UserMessage` in the stream therefore does not necessarily contain text that a person typed.